Paying more per task for speed can be capped or uncapped. A developer optimizing a Claude application's latency who tolerates a total per-task cost of no more than two times today's selects "Up to double today's cost". One who puts latency first regardless of the price per task selects "No cost limit". These are the two options in `/claude-api latency-optimize` beyond the default of no extra cost.